During a pilot, an endpoint engineer named Yuki pushed one specific Claude build to ten test laptops through her device management system (MDM). The next morning several laptops were running a newer version than the one she had assigned.

This is the default behavior of Claude Desktop for Windows. The app checks for updates approximately every four hours and applies them automatically, independent of the version that the MDM has assigned. The in-app updater and the MDM can then conflict.

Before deploying widely, Yuki should choose a single update owner. If the MDM owns versions, she sets the `disableAutoUpdates` policy to 1 and pushes new MSIX builds on her own schedule. If Claude Desktop owns versions, she leaves `disableAutoUpdates` unset, deploys once through a Win32-wrapped `Add-AppxProvisionedPackage` install, and adds a custom detection script that accepts the provisioned version or any higher one.